**Q: Created a Managed Agents session, status is `idle` straight away, nothing happening. Broken?**

It's most likely fine. In Claude Managed Agents (beta, header `managed-agents-2026-04-01`), a session created without `initial_events` begins in `idle`. That parameter is spelled `initialEvents` in Java and PHP, and `InitialEvents` in C# and Go.

The `idle` status means the agent is waiting for input. That input can be a user message, or it can be a tool confirmation. For a brand-new session that received no initial events, send it a user message to give it work. If you see `idle` later in a session, consider whether the agent is waiting on a tool confirmation from you.